**Q: I run a small shop on Shopify and someone told me Claude can work with it. Is there an actual add-on for that, and where would I find it?**

Yes. The Claude marketplace lists a plugin called Shopify at claude.com/marketplace/plugins/shopify, where an "Add to Claude" link is offered. Its one-line description reads "Build, manage, and analyze your Shopify store," and those three verbs cover its scope. Building means creating a new store and adding products. Managing covers work such as inventory, discount codes, orders and customer details. Analyzing means pulling analytics on how the store performs. The listing also refers to the plugin as Shopify for Claude, and it names 24 tools that come with it.